Message threads are a Claude API latency change that stops re-sending the conversation, and they exclude certain other latency changes. A measured latency search, which weighs many changes on an eval, respects that exclusion when it builds combinations (sets of changes switched on together). The thread goes into one combination and the changes it excludes go into an alternative one. No single combination ever has both switched on, which is the general treatment for changes that can't run together.